`new_otlp_endpoint` and `previous_otlp_endpoint`, the endpoint fields of the Claude Compliance API activity `org_cowork_otlp_settings_updated`, do not always contain a URL with a scheme. If the Cowork OpenTelemetry export endpoint was entered as only a host and port, it is recorded as entered. An empty string means the endpoint was cleared. `<unparseable-url>` means it was entered in some other form, such as text that is not a URL or a URL whose port is not a number.